The term context rot refers to accuracy and recall getting worse as the token count in a model's context window increases. For developers on the Claude API, it qualifies the benefit of a large window. More space does make longer and more complex prompts possible, yet extra context is not automatically better, and curating what goes in is as important as how much room exists.